`/fork` in Claude Code starts the background copy in the main working tree when you launched the session inside a linked worktree of a repository that has one. The copy follows the same rule of making code changes in a worktree of its own, unless it edits in place, but it gets no instruction to base its branch on yours. The confirmation ends with `runs in the origin tree`. The copy is listed in agent view, which is in research preview.